AI Fluency for Scientists (beta) on Claude Academy ends its journal-policy exercise with a manual check. Once Claude has summarized a journal's AI policy with supporting quotes, the scientist opens the policy and finds each quote. Claude's answers tell the scientist where to look, while the policy itself is the authority. Because these rules change often, the course says to read the policy again at each submission.